**Q: Which arms of the Claude preserved-thinking A/B/C test actually get executed?**

Arms 2 and 3. Arm 2 runs your unfixed harness with `drop_block`, the setting under which the Claude API discards `thinking` blocks invalidated by edits to earlier turns. Arm 3 runs the fixed harness with that same setting.

Arm 1 involves no new run: it is the score your eval already produced for the harness as it stands today. That number carries one condition. It is a clean baseline only if those earlier runs received no 400 errors from the preserved-thinking check, which compares the replayed conversation with the record in each block's `signature`. The check applies to models such as Claude Fable 5.1, Claude Mythos 5.2 and Claude Haiku 5.5.